**Quick check: in a project built with the zoom-meeting-sdk-windows skill, I should be able to edit the meeting credentials from inside Visual Studio, yes?**

Yes. The `zoom-meeting-sdk-windows` skill, part of the partner-built Zoom plugin in Anthropic's knowledge-work-plugins repository, requires `config.json` to be visible in Visual Studio's Solution Explorer and easy to edit directly from there. That file holds `sdk_jwt`, `meeting_number` and `passcode`. The skill says developers "should never have to hunt for it in File Explorer". To meet the requirement, the file is included in the `.vcxproj` and placed in a "Config" filter in the `.vcxproj.filters` file.